For availability, an operator of on-demand runners in a Claude Code self-hosted environment (public beta, for Team and Enterprise plans) can start a second or third copy of the process that polls Anthropic for spawn requests, all pointed at one environment. The server lets only one copy claim a given request, and no copy carries state from one poll to the next. Every copy must be started with an identical `--expected-spawn-seconds`, the server-side lease for a spawn request. The process being replicated is the orchestrator, `claude self-hosted-runner orchestrator`.